On Claude Models on Google Cloud (Anthropic managed), the Safety Cases API is in beta and takes Google Cloud credentials for authentication. Its requests are built on the base URL without the workspace, to which the caller adds the API's path. Listing the Safety Cases that Anthropic has sent to the organization, for example, appends this path:

```
/v1/compliance/review/cases
```

Each request also carries the `anthropic-version` header.